Projects and Skills serve different purposes in Claude, according to Anthropic's "Skills explained" guide (March 5, 2026). Projects, which are workspaces with their own chats and knowledge bases, give Claude persistent context for a specific body of work, such as a company's codebase, a research initiative or an ongoing client engagement. Skills, which are folders of instructions, scripts and resources, teach Claude how to do something. Anthropic treats copying the same instructions across multiple Projects as a signal to create a Skill instead.